Experimental mixed-reality collaboration is the last of five Unity scenarios for the Zoom Video SDK in the partner-built Zoom plugin for Claude, which sits in Anthropic's knowledge-work-plugins repository. It integrates session media with custom rendering pipelines. The scenario comes with a condition: it needs an explicit fallback for cases where the wrapper's feature parity is incomplete.